A company that makes a contract-drafting tool removed its option for customers to pay for their own Claude usage. Three months later, several clients ask for it back, and an engineer hopes to reuse the old client ID still sitting in a config file.

That ID belonged to a deleted Linked billing app (a Claude Platform OAuth beta feature for billing Claude API requests to a customer's organization), and it no longer works. Offering Linked billing again means creating a new app and having every customer link to it.

The replacement begins in testing, where only named test users can link, and it receives a new client ID that the engineer needs to put in place of the old one. Spend caps, the monthly limits that customers set on what the old app could bill them, aren't carried over to the new app.